Every time the AI job finishes, Dana, who maintains an internal billing tool, sees that Claude worked on the task but left no comment and opened no merge request. She has been copying its output from the job log into GitLab by hand.

Dana's job runs Claude Code for GitLab CI/CD, which is in beta and maintained by GitLab. When such a job can't write comments or open merge requests, token permissions are one likely cause. She has two options. She can ensure that `CI_JOB_TOKEN`, GitLab's token for the job, has sufficient permissions for the project. Alternatively, she can use a Project Access Token with the `api` scope instead. Credentials belong in GitLab CI/CD variables and are never committed to the repository. If permissions are already sufficient, she should check that `mcp__gitlab` is enabled in `--allowedTools`.